**GitHub app ID `1236702`**

The number `1236702` goes in `app_id` when GitHub's API configures a branch protection rule, and in `integration_id` when it configures a ruleset. Its purpose is to tie a required check to the right reporter, because choosing **any source** lets a check with the same name from somewhere else satisfy GitHub. The ID belongs to the Claude app, which should be the source of the required **Claude Approvals** check that reports who still has to approve a pull request.